**Deciding whether a pricey Claude tier can be left out**

Before dropping an expensive Claude tier from an eval-driven cost search, compare its projected low-effort cost with the medium-effort cost of the tier just below. If any projection inside the documented error band comes in cheaper, the tier remains a candidate. It also remains if measured or reported evidence on tokens per task indicates the gap closes for this kind of workload. Removal to the above-grid extension needs both tests to go against the tier, which is the rule of the cost-plausibility screen.